**Acceptance checklist: after a linked Claude Console organization accepts the EFS terms**

A linked organization is a workload organization under a Claude Enterprise parent organization. Work through these checks once such a Claude Console organization has accepted the Enterprise Frontier Safeguards (EFS) and Enterprise Data Controls terms.

**1. No separate enablement step is pending.** Accepting the terms is what turns the Compliance API on and starts recording the organization's activity. It applies to this organization alone, so the parent and the other linked organizations keep their previous state.

**2. The toggle shows as locked.** Open the Compliance page in the Claude Console at `platform.claude.com/data-controls/compliance`. The **Compliance API** toggle should be locked on. That matches the rule that the organization can't turn the Compliance API off itself.

**3. The integration uses a key created after acceptance.** Create a new Console Admin API key on the Admin keys page, and export it:

```bash
export ANTHROPIC_ADMIN_KEY=sk-ant-admin01-...
```

The new key is restricted to your organization. It reads your activity, and it can't read the other organizations under the parent.

**4. No older key remains in the configuration.** A key that predates the acceptance can fail with "Insufficient scope: Activity Feed" or with "Key not restricted to the organization". If either error appears, check which key the integration actually loaded.

**5. The API agrees with the Console.** Call the Admin API's Get Compliance Settings endpoint with the new key. The check passes when `state.type` in the response is `enabled`. This is an alternative to the visual check in step 2 and suits an automated setup script.

When all five checks pass, the new key is ready to read the organization's events from the Activity Feed at `GET /v1/compliance/activities`.